`Display: anthropic.ThinkingConfigAdaptiveDisplaySummarized` is the setting that makes thinking text non-empty on Fable 5/5.1/5.2, Mythos 5/5.1/5.2, Opus 4.7+ and Sonnet 5+. Thinking is Claude's internal reasoning, and on these Claude API models displaying it is opt-in. The default display is omitted, which leaves the thinking text empty. In the Anthropic Go SDK the setting belongs to the adaptive thinking config:

```go
adaptive := anthropic.ThinkingConfigAdaptiveParam{Display: anthropic.ThinkingConfigAdaptiveDisplaySummarized}
```